**Q: Can someone show me a real `autoModeRules` example for Claude Desktop on 3P? I want to describe our ticket system, allow ticket updates, and forbid package publishing.**

This value gives the Auto mode safety classifier, which reviews Claude's actions, one service description, one allow rule and one block rule:

```json
{
  "autoModeRules": {
    "environment": [
      "$defaults",
      "Key internal services: the ticket tracker at tickets.example.corp"
    ],
    "allow": [
      "$defaults",
      "Creating and updating tickets in the ticket tracker is allowed: routine support work"
    ],
    "hard_deny": [
      "$defaults",
      "Never publish a package"
    ]
  }
}
```

Begin every list with `"$defaults"`, which keeps the built-in rules alongside yours. An `environment`, `allow`, or `hard_deny` list that leaves it out can replace the built-in rules.